**Troubleshooting: look-alike methods in the Anthropic Python SDK**

Each entry assumes that `client` is a client instance from the Anthropic Python SDK.

**You asked for a file and received `FileMetadata`.** The code probably called `client.files.retrieve_metadata(file_id)`, which requests GET /v1/files/{file_id}. Content lives one path segment deeper. Switch to `client.files.download(file_id)`, which requests GET /v1/files/{file_id}/content and returns a `BinaryAPIResponse`.

**You are unsure what the other file calls should return.** Uploading with `client.files.upload(**params)` is a POST to /v1/files, and the expected result is `FileMetadata`. Listing with `client.files.list(**params)` is a GET on /v1/files that yields `SyncPageCursor[FileMetadata]`. Removal with `client.files.delete(file_id)` is DELETE /v1/files/{file_id}, and it returns a `DeletedFile`.

**You meant to delete a message batch but received a `MessageBatch`.** Check whether the code called `client.messages.batches.cancel(message_batch_id)`. That method posts to /v1/messages/batches/{message_batch_id}/cancel and returns a `MessageBatch`. Deletion is its own call, `client.messages.batches.delete(message_batch_id)`, which sends DELETE /v1/messages/batches/{message_batch_id} and returns a `DeletedMessageBatch`.

**Python rejects the arguments when you fetch or delete a skill version.** Both `client.skills.versions.retrieve` and `client.skills.versions.delete` have the parameters `(version, *, skill_id)`. The URL, /v1/skills/{skill_id}/versions/{version}, puts the skill first, but the methods put the version first and accept `skill_id` only by keyword.

```python
found = client.skills.versions.retrieve(version, skill_id=skill_id)  # GET, SkillVersion
removed = client.skills.versions.delete(version, skill_id=skill_id)  # DELETE, DeletedSkillVersion
```